**One multiplier won't do for a quoting calculator**

An agency that builds chatbots for hotels gives clients a price quote per model. Its calculator multiplies the input price by one fixed fraction to estimate text reused through prompt caching, and the comparisons come out skewed.

Reusing cached text is billed as a cache read, and its price as a share of the base input price depends on the Claude model:

- **2.5%:** Claude Fable 5.2, Mythos 5.2, Fable 5.1 and Mythos 5.1
- **5%:** Claude Opus 5.6, Opus 5.5, Sonnet 5.6 and Sonnet 5.5
- **10%:** other models, including Claude Mythos 5

Per million tokens, that works out to $0.20 on Claude Fable 5.2 ($8 base), $0.20 on Claude Opus 5.6 ($4), $0.10 on Claude Sonnet 5.6 ($2) and $1 on Claude Mythos 5 ($10). The calculator needs a percentage stored for each model.